`slab/` is the folder to monitor in a customer-owned bucket for Enterprise Frontier Safeguards (EFS, in beta on Claude Platform). Sealed Safety Data arrives there, so watching it for new objects is how you notice that the bucket has stopped working. Don't count on an email or on the bucket's status to warn you. If you notice a failure, tell your Anthropic account team as soon as you can.